**Is there a grace period after removing claude.ai content programmatically?**

No grace period exists. A chat, file, project document, or whole project that a Claude Enterprise organization removes by API cannot be brought back after the call succeeds. The opposite assumption, that nothing survives, is also unsafe, because related content can remain. One case is a file uploaded to a chat with code execution on: Delete file doesn't remove the copy that the chat keeps for running code. Both properties, permanence and possible leftovers, belong to the delete endpoints of the Claude Compliance API.